**Standard and Premium seats in Claude Enterprise**

Standard and Premium are legacy Claude Enterprise seat types, and they are no longer available for new Enterprise contracts. They apply only to organizations that were provisioned with them before the transition to usage-based billing. These older seat-based plans have a different billing structure than the usage-based model, which uses a single seat type called the Enterprise seat. An organization is on a seat-based Enterprise plan if Standard and Premium seats appear in Organization settings > Members.